Three people can change Claude settings at a retailer's European division. After a setting changed unexpectedly, the division's IT head started a spreadsheet where administrators note their own edits, and it's already incomplete.

The division runs Claude Desktop on 3P, meaning inference goes through a third-party provider, and it manages the app with the web-based Enterprise Admin Console. With the console, she can turn on the Compliance API to record administrator activity.

The switch reaches further than her division. Once on, the Compliance API starts recording in every organization under the same parent organization, which here would include the retailer's other divisions if they share that parent. She should check what it captures before turning it on.